**Q: Cowork only runs in the desktop app, right? I was hoping to use it from my phone or a browser.**

That isn't the whole picture. Cowork, a workspace in Claude, is available in the Claude Desktop app, and it is also available on web and mobile through remote sessions. The condition is that remote sessions may not be included for everyone, so check availability for your plan before counting on phone or browser access. If you want Claude to work with files stored on your computer, such as a folder of bank statements, start the task from the Claude Desktop app, where Claude reaches your local files through the app while it is open.